A daily message roundup in Claude Cowork is incomplete for a person whose conversations also happen in Teams chats and Outlook threads, unless Claude can reach those tools. To get both included in the sweep of unread messages, the user connects Microsoft 365. That single connector, a link between Claude and the user's systems, covers Teams and Outlook alike.